**I'm new to Claude Managed Agents. My UI shows the agent's words by collecting `agent.message` events. Will that capture everything it writes if the session uses async tools?**

You can't depend on that. Async tools are a setting in the Managed Agents beta, chosen at session creation, that lets the agent keep working and respond to messages while its tool calls run. In such a session, `agent.message` events still occur, for instance with a draft you asked for or the outcome of a tool call. An `agent.message` isn't guaranteed for all of the agent's text, however. Any client logic that expects one for every piece of text needs to be revised before it handles these sessions.